**Did Anthropic ever add Claude's Slack sessions to the Compliance API, and if so, when?**

Yes. Anthropic announced on November 3, 2026 that the Compliance API returns transcripts of Claude Tag sessions started in Slack. The release was labeled a beta, and it was made available to Claude Enterprise organizations. The changelog entry carried the title "The Compliance API returns Claude Tag sessions" and described the change as working with the key and scope an organization already uses, meaning its existing Compliance Access Key with the `read:compliance_user_data` scope. Two conditions go with that date: the beta status and the Enterprise account type.